**Note for a Team Lead: Helping Colleagues Get Comfortable with Claude Cowork**

A team that is new to Claude Cowork needs to grasp one idea first. As the Claude Academy course "Introduction to Claude Cowork" frames it, Cowork is more than chat, because a person can delegate real work to Claude through it. Two kinds of support can help colleagues act on that idea.

**Examples from inside the team**

Anyone who has already gotten value from Cowork has something to share. The course names three things worth passing along:

- a use case that proved valuable,
- a workflow that produced great results,
- a skill the person has built.

Sharing any of these with the team may be what a hesitant teammate needs to become more comfortable working with Claude. The course lists sharing as one of the exercises a learner can pick for the week.

**Learning paths for background**

Colleagues with more general questions can be pointed to two learning paths that the Cowork course recommends.

Suppose a teammate asks how to write a prompt, how to evaluate the output, or whether AI suits a given job at all. Those three topics are the content of "AI Fluency: Framework & Foundations", which covers the foundations of working effectively with AI, including knowing when AI is the right tool and when it isn't.

Suppose instead that a teammate asks what generative AI tools are able to do. "AI Capabilities and Limitations" addresses that question with a deeper survey spanning modalities and surfaces.